Captions that restart at every cut are what happens when the segments of a multi-part video are subtitled one by one. To keep timing continuous across a multi-segment UGC (user-generated-content style) ad, the subtitle pass should run once, on the joined final video, after the clips have been generated without any Seedance-made subtitles. QuickDesign's Claude skill, quickdesign, found in the anthropics/claude-plugins-community repository, gives Claude this rule and names `quickdesign video subtitle` as the command for that single pass.